A front-end developer, Sofia, has been asked to add a testimonial block to a client's site. She first needs to see how the existing content is structured in Agility CMS, and then she needs to save a new building block.

The Agility CMS MCP server, the connector in the Claude marketplace through which AI assistants work in Agility, has tools for models and containers. Four of them retrieve model information: `get_content_models`, `get_content_model_details`, `get_component_models` and `get_component_model_details`. Two of them save: `save_component_model` and `save_container`. The listing describes inspecting or changing content models and component models as part of the server's workflow. Sofia can ask to see the existing component models and their details, then describe the new one. Saving depends on her Agility permissions, because read-only users stay read-only.